**Q: Our Claude apps gateway pod runs in one AWS account, but we have a Bedrock allotment in a second one too. Can one gateway use both?**

It can: define one Amazon Bedrock upstream per account in `gateway.yaml`, each with a distinct `name:`. With `auth: {}`, the default credential chain uses the pod's identity. For the second account, add `assume_role` to reach it with short-lived credentials, or set explicit credentials or a bearer token in `auth:`. With static keys loaded from environment variables:

```yaml
upstreams:
  - name: bedrock-od
    provider: bedrock
    region: us-west-2
    auth: {}
  - name: bedrock-acct2
    provider: bedrock
    region: us-east-1
    auth:
      aws_access_key_id: ${ACCT2_AKID}
      aws_secret_access_key: ${ACCT2_SK}
```

The gateway tries these in order and reaches the second account on failover.